**Worked Example: Giving a Desktop MCP Client a URL-Based Client ID**

A developer ships a Model Context Protocol (MCP) client as a desktop application and wants it to use OAuth Client ID Metadata Documents, the registration method from SEP-991 (created 2025-07-07, Final), in which the `client_id` is an HTTPS URL pointing to JSON metadata.

**Hosting.** The application can no longer be purely a desktop program, because the method requires a metadata file behind an HTTPS URL. The developer already runs a download page at `app.example.com` and adds one static file there. SEP-991 expected this burden to be low for that reason: static JSON is straightforward to host, and most known clients have a webpage.

```json
{
  "client_id": "https://app.example.com/oauth/client-metadata.json",
  "client_name": "Example MCP Client",
  "redirect_uris": [
    "http://127.0.0.1:3000/callback",
    "http://localhost:3000/callback"
  ],
  "grant_types": ["authorization_code"],
  "response_types": ["code"],
  "token_endpoint_auth_method": "none"
}
```

**Fallback.** The client checks the server's OAuth metadata for `client_id_metadata_document_supported: true`. Where support is missing, it falls back to Dynamic Client Registration (DCR) or pre-registration. The proposal is fully backward compatible: existing DCR implementations and pre-registered clients keep working unchanged, and servers may adopt the new method incrementally.

**Reference code.** The developer reads the prototype in pull request #839 of `modelcontextprotocol/typescript-sdk`. It shows metadata hosting on the client side, fetching and validation on the server side, integration with existing MCP OAuth flows, and error handling with fallback behavior.

**Limits.** SEP-991 rates the method a strict improvement over DCR for the most common open-ecosystem case, yet the method alone cannot stop localhost URL impersonation. Better support for OS-level attestations and `jwks_uri` values is named as a possible later extension. The current MCP specification governs the actual requirements.